An appliance repair assistant lets users upload a photo of a broken part at any point, and its code sometimes adjusts how Claude picks among the available tools. The developer sees cache reads dip at those moments and fears the large tool list and instructions are being reprocessed too.

The effect on prompt caching in the Claude Messages API is narrower than that. The cache has three levels: `tools`, `system` and `messages`. Changing the `tool_choice` parameter affects only message blocks. Adding or removing images anywhere in the prompt also affects only message blocks. In both cases the messages cache is invalidated, while the tools cache and the system cache stay valid. The dip therefore comes from the conversation history. Keeping `tool_choice` constant and leaving the set of images unchanged between requests avoids these two causes of invalidation.